`requires_action` is the native gate in Claude Managed Agents that pauses an agent for a human. The Claude Cookbook's MongoDB Atlas fraud-review agent relies on it as the middle step of its work. First the agent reasons over what MongoDB retrieves. On a risky call it stops at the `requires_action` gate and waits for a person. Then it writes its verdict back to MongoDB. The gate supplies the human-in-the-loop part of the design.